**Q: User hits a Stop button mid-response. How do I kill a `client.messages.stream()` request in Python?**

Call `stream.close()`, which aborts the request. With the asynchronous client of the Anthropic Python SDK, that is `await stream.close()`, and the synchronous client drops the `await`. You don't need it for ordinary cleanup, because the stream is cancelled automatically when its context manager (the `async with` or `with` block) exits. The explicit call is for ending the stream before that point. In this example, `stop_requested()` is your own function:

```python
async with client.messages.stream(
    max_tokens=1024,
    messages=[{"role": "user", "content": "Say hello there!"}],
    model="claude-sonnet-5-6",
) as stream:
    async for text in stream.text_stream:
        print(text, end="", flush=True)
        if stop_requested():
            await stream.close()
            break
```